**My Zoom Contact Center config has ended up with OAuth credentials sitting beside campaign and flow keys. Is that a sign I've set it up wrong, and is there anything I should be careful about?**

The mix is common. The contact-center skill of the Zoom plugin in Anthropic's knowledge-work-plugins repository notes that Contact Center implementations often combine OAuth credentials with flow/campaign keys. A project might hold `ZOOM_CLIENT_SECRET` for OAuth token exchange alongside `ZCC_CAMPAIGN_API_KEY` for web embed campaign authorization. The skill's warning is about where such values are stored: "Keep OAuth secrets and campaign keys out of client-side source control." The warning covers both kinds of value, so it applies to your campaign keys as well as your OAuth secrets.